**Does a model switch in a DM carry over to my other conversations?**

*New to this. If I ask Claude to change models while messaging it privately in Slack, does that change it everywhere? And what about a group DM with two teammates?*

It stays local in both cases. With Claude Tag (Team and Enterprise plans), the plain-language request that works in a channel thread also works in direct messages:

```text
@Claude switch to Claude Opus 5.5 for the rest of this thread.
```

In a one-to-one direct message, the switch covers that conversation and no others. In a group DM, it covers the thread in which you made the request. Either way, you can only get a model that your organization offers.